Moving a Claude Managed Agents (beta) agent from the other multiagent type to `multiagent_20261001` discards the earlier multiagent settings, because a change of type swaps out the whole block. Whatever the agent should keep has to appear in the new block. The opposite situation needs no such care: a developer who only rewrites the agent's `system` prompt can omit the block, and all of it survives. Both outcomes depend on whether, and with which type, the `multiagent` field appears in `agents.update()`.